**Q: With Anthropic's Design plugin, I assume the design-critique skill only runs if I type the slash command. Correct?**

No, the slash command is just one way in. You can invoke the skill explicitly, with an argument that is a Figma URL, a screenshot or a description of the design:

```
/design-critique $ARGUMENTS
```

The skill's description also lists ordinary phrases as triggers: "review this design", "critique this mockup" and "what do you think of this screen?". Sharing a Figma link or a screenshot for feedback is a trigger as well. The skill is published in the anthropics/knowledge-work-plugins repository on GitHub.